**`cache_creation_input_tokens` and `cache_read_input_tokens` in Claude Code**

These are the two token counts that describe prompt cache performance in Claude Code, and the API reports both on every response. `cache_creation_input_tokens` counts the tokens written to the cache on that turn, which are billed at the cache write rate. `cache_read_input_tokens` counts the tokens served from the cache on that turn, which are billed at the model's cached token rate, a rate below the standard input rate. A statusline script that reads the `current_usage` object is the most direct way to watch the two counts live.